Usage measured every hour, billed once a month, and charged after the fact: that is the payment rhythm for Claude models deployed in Microsoft Foundry. Someone reconciling these costs should look at the Azure bill, because the charges flow through the Azure Marketplace. The quantity on that bill is denominated in a unit named the Claude Consumption Unit, abbreviated CCU. Since invoicing is in arrears, the monthly invoice covers consumption that has already taken place.